A university's IT developer retires last term's course workspaces from a Claude Enterprise organization. Empty ones disappear without trouble, but the busy ones are rejected every time, and retrying changes nothing.

The rejected ones are classic projects, the kind that bundles chats, and they still have chats attached. The Compliance API's Delete project endpoint refuses a classic project as long as any chat remains in it. The response is HTTP 409 with this body:

```json
{
  "error": {
    "type": "invalid_request_error",
    "message": "The \"claude_proj_01KGp4eZNug9ri4kE35RSppq\" project cannot be deleted as it has chats attached to it. Delete or detach all chats, and try deleting the project again."
  }
}
```

The error type to expect is `invalid_request_error`, and the message names the project. The developer should empty the project first, by deleting every chat or moving it out of the project from claude.ai, and then send the project delete again.